**How Claude learns where to request a token**

With default settings in Claude Enterprise, Claude finds the OAuth URLs for a tunneled MCP server by reading what two servers publish. The MCP server publishes `/.well-known/oauth-protected-resource`, while the authorization server normally publishes `/.well-known/openid-configuration` or `/.well-known/oauth-authorization-server`. Whatever Claude calls directly needs either a public address or a tunnel hostname, meaning an MCP tunnel address that only Claude can connect to. Three things fall under that rule: the metadata, the token endpoint and, if used, the dynamic client registration endpoint.